Transactional lawyers using Claude for Legal reach their contracts and documents through several connectors. Renewal dates, clauses and the contract register come to `commercial-legal` from Ironclad, while executed contracts, envelope status and CLM metadata come from DocuSign / DocuSign CLM. Document versions and DMS matter workspaces reach `commercial-legal` and `corporate-legal` via iManage, and defined-terms checks and in-document drafting via Definely. Each of these requires a customer subscription. Files and folders in VDRs and matter rooms are read for `corporate-legal` from the user's tenant through Box.